After one experimental workspace ran up a surprising bill, the founder of a crossword-generator app asked her developer to put spending caps under script control. The company has a Claude Console organization, and the developer had understood the spend limit endpoints to be a Claude Enterprise feature.

Those endpoints live at `client.beta.organization.spend_limits` in current SDK releases, and Claude Enterprise organizations call them with a scoped key that the primary owner creates in claude.ai. An early-access preview opens another route: some Console organizations can use their admin credential instead. With it they can set, read, list and delete spend limits on the organization and on its workspaces.

The preview covers only some Console organizations, so the developer should confirm that the company is one of them before building the script around it.